Before signing a contract to build a recipe-translation app, a freelance developer named Priya has to estimate what the model will charge for the text she sends and the text she gets back.

For Claude Opus 5.5, Anthropic lists two rates, both counted in tokens, the units in which a model's text is billed. Input, the text sent to the model, costs $4 per million tokens. Output, the text the model generates, costs $20 per million tokens. These prices are 20% less than those of Claude Opus 5. Priya multiplies each volume by its own rate: a month with 10 million input tokens and 2 million output tokens comes to $40 for input and $40 for output, or $80 in total. Fast mode, a research preview, has separate pricing at $8 / $40 per million tokens.